An independent consultant who sells training workshops keeps his deals in a spreadsheet and has linked none of his work tools to Claude. He assumes a sales assistant would be useless to him until he does. With the sales plugin in Anthropic's knowledge-work-plugins repository, that assumption is wrong. Connectors are the links to outside tools such as a CRM (customer records system), email or a calendar, and every skill in the plugin works without any of them.

He can upload a pipeline export, a transcript or a list of accounts, and the skill works from that file. He also learns the limits of each result: with nothing connected, a skill says plainly what it used and what it could not see.